Claude Cowork needs two things from the user to size a market: a description of the market and a list of the outputs wanted. Typical outputs are a PowerPoint presentation, an Excel workbook with detailed methodology and a Markdown source document with citations. Claude takes care of the methodology and saves the finished files to the user's computer. For a task started from the Claude Desktop app, that saving goes through the app while it is open.